`putAdditionalBodyProperty`, along with `putAdditionalQueryParam` and `putAdditionalHeader`, lets Anthropic Java SDK code send Claude API request parameters that are undocumented or not yet covered by the SDK's types. Each method name indicates its target: the request body, the query parameters or the headers. The counterpart for the return trip is `_additionalProperties()`, which exposes undocumented properties on a response. The SDK's typed interface remains aimed at the documented API.